**Finding text in a fullscreen Claude Code conversation**

Someone used to locating earlier output with `Cmd+f` or tmux search needs a different route once the Claude Code CLI runs in fullscreen rendering (research preview). That renderer draws on the alternate screen buffer, as `vim` and `htop` do, so the conversation isn't in the terminal's scrollback. To find text, enter transcript mode by pressing `Ctrl+o`, then press `/` for a search or `[` to write the conversation out to scrollback.